**Ten thousand survey forms and a question of where each field is**

A team digitizing paper surveys needs a rectangle around every answer field. Before launching the whole batch through the Claude API, it names the format in the prompt (`[x1, y1, x2, y2]` in pixels), overlays the boxes from a few pages on the scans and inspects them. Those steps matter because Claude's spatial reasoning is limited. The capability in use is Claude's locating and labeling of image regions, which also covers tables, chart elements and UI components for OCR, chart parsing and UI element location.